An orchestra's developer keeps a hand-written log of every certificate the team registers for the link between Claude and its sheet-music archive. The log only records what the team remembers to write down, and he wants a record kept by the system.

Claude Enterprise MCP tunnels provide two. A newly added certificate authority (CA), against which Anthropic verifies your proxy's server certificate, appears on the tunnel's page in **Organization settings > Tunnels** at https://claude.ai/admin-settings/tunnels. It also appears in the Compliance API, provided that API is turned on for the organization.

One caution applies to both: each record reaches you through Anthropic's content delivery network (CDN), so they share a delivery path. Anthropic sends no email about a CA change, which means someone has to open the page or consume the API activity to see an addition.